**Q: Our code saves every thinking block and replays it on the next Claude API call. How should it handle a half-written block when Resumable Messages is enabled?**

There is no half-written block to save. When Resumable Messages is turned on and a `thinking` block is unfinished, the Claude API leaves that block out of the response's `content` entirely. The block also has no signature, and it can't be sent back in a later request, so your replay logic has no way to pick it up. The Resumable Messages token is the only thing that continues the unfinished thinking, which means your code must keep that token and resume with it.